# Decision guide: your harness edits history, so which option fits your model?

Some Claude API harnesses rewrite earlier turns. Models that run the preserved-thinking prefix check detect this, because a `thinking` block's signature records the conversation that preceded it. The right response depends on the model.

**Claude Haiku 4.5.** This model has no prefix check. Treat its silence as no evidence about newer models.

**Claude Haiku 5.5 with `thinking: {"type": "adaptive"}`.** All three behaviors of `prefix_mismatch_behavior` are open. Pick `"error"` to get a 400 on edits, pick `"drop_block"` to discard failing blocks as `prefix_binding_mismatch`, or leave the field unset for a `thinking_mismatch_allowed` record.

**Claude Haiku 5.5 with `thinking: {"type": "disabled"}`.** `block_binding` is a 400 in this mode, so dropping is not on offer, yet existing blocks are still checked. An edited history with the beta header alone was observed to list `thinking_mismatch_allowed`. Make the history append-only, or remove thinking blocks from the edited turn forward.

**Claude Fable 5.2 or Claude Mythos 5.2.** Leaving the field unset is not a soft option. Every account gets a 400 for an edited history with the field unset, header or no header, exactly as in `"error"` mode, and record-only reporting does not exist. Set `"drop_block"` if an edited request has to succeed. Results from Claude Fable 5.1 do not transfer, since a 400 there is possible but not certain.

**Claude Opus 5.6 or Claude Sonnet 5.6.** The check is likewise enforced on every account, according to documentation not yet confirmed by direct observation.